**Three callers, one status code: sorting out `403` responses**

On a self-hosted Claude Managed Agents server with single sign-on, callers present tokens from an OpenID Connect identity provider. The server reads the groups in the token, compares them with the `roles` entries in its settings file, and grants `admin`, `developer`, or `user`, taking the highest one that matches. A `403` can have different origins, as three callers show.

**Tomás, a new hire.** His token is valid, but he belongs to no mapped group. The server's log line for his request contains `token holds no role`. Adding him to a group that a `roles` entry covers resolves it.

**Ingrid, a long-serving engineer on Microsoft Entra ID.** She is in a mapped group, yet she also matches no entry. Entra ID drops the `groups` claim altogether for people with many memberships, so her token gives the server nothing to compare. One remedy is to have Entra ID emit just the groups assigned to the application. The other is to assign app roles to people in Entra ID and add `groups_claim: roles` to the issuer entry.

**Kwame, who holds `user`.** He signs in without trouble and is refused only when he sets a certain session metadata key. His server forwards that key to other services in request headers or agent tokens, and a `user` who sets a forwarded key gets `403`. A `developer` can choose any value, so promote him only if he is trusted to pick values that those services might rely on.

A `401` is a separate matter: the token failed a check, and the log line containing `oidc token` states why. The server API key keeps its administrator access after single sign-on is enabled.